# Worked Example: Resuming an Old Chat in Claude Code 2.1.336 for VS Code

A developer runs the VS Code extension of Anthropic's Claude Code, version 2.1.336, in the interface that the changelog calls the "new look". She wants to continue a local session that she had archived.

**Step 1: the message.** She types a follow-up request in the archived session and sends it. The session reappears in the session list, because 2.1.336 returns an archived local session to the list when a message is sent in it.

**Step 2: the MCP server.** The task needs an MCP server, so she pastes a plain command line into the Command field of the MCP dialog, and the dialog splits it. On the server's page she can read its scope and its address, which the new look displays. Had she been signing in to a claude.ai connector, the sign-in would have said how it ends.

**Step 3: the thinking blocks.** Several thinking blocks appear in the chat. She clicks one, and only that block opens. Later she presses Ctrl+O, the shortcut that opens or closes all of them.

**Step 4: the search results.** Claude runs the Grep and Glob tools to find files. The files found appear as links under each tool's row, and she opens two of them from there.

**Step 5: the finished edit.** When an edit is complete, she chooses Open diff. The diff editor shows the edit with the whole file.